**A keyword lookup that skips last season's work**

Halima plans weddings. She types "florist" into Claude's lookup box and gets several chats and a conversation from last week. The multi-step vendor comparison that Claude built for her months earlier, before her account changed layout, is absent from the results.

This is how **Search** works in the unified Claude experience, where chat and Claude Cowork share one conversation (Pro, Max, and Ultra plans, and Team and Enterprise plans with **Chat and Cowork unified** on). Search covers chats and new conversations, and it doesn't include older Cowork tasks. Her vendor comparison was a Cowork task from before the change, so a different keyword won't surface it.

Halima can still find the task by name in **Recents** at claude.ai/chats, or in **Library** if her account has the new look.